The `telemetry` mod is a plugin that the Claude Code CLI seats by itself. It is present on every build whose own analytics are on, and it runs nowhere else. Its clients are the plugins bundled with the CLI and the official plugins; rows and marks (the analytics entries made by `$.telemetry.log` and `$.telemetry.mark`) from any other caller are refused.